"Product information" is the second task in Anthropic's car insurance example of a Claude support chatbot. It covers providing information about electric vehicle coverage, answering questions on insurance needs unique to electric vehicles, handling follow-ups about the quote or insurance details, and offering source links when appropriate. Giving coverage information requires that Claude have the necessary facts in its context, which might imply that a RAG (retrieval-augmented generation) integration is necessary.